**To save round trips, I planned to have my Agent Skills activation tool read every script and reference file and return them with the instructions. Good idea?**

No. A dedicated activation tool can enumerate the supporting files in a skill's directory (scripts, references, assets), but it should not eagerly read them. Return the list of files along with the skill content, and let the model open specific ones on demand with its file-read tools once the skill's instructions refer to them.

If a skill directory is large, consider capping how many files you list. When you do, add a note saying the listing may be incomplete.